**How to audit a model inventory for fallback credit**

Retrying a refused request on a second model can mean paying to cache the conversation again. Fallback credit, a Claude Platform beta with the header `fallback-credit-2026-07-01`, removes that double cost and has no charge of its own. These steps check an existing inventory against it.

1. **List the model IDs in use and match them exactly.** Ten models are listed as supported:
   - Sonnet: `claude-sonnet-5-5`, `claude-sonnet-5-6`
   - Opus: `claude-opus-5`, `claude-opus-5-5`, `claude-opus-5-6`
   - Mythos: `claude-mythos-5-1`, `claude-mythos-5-2`
   - Fable: `claude-fable-5`, `claude-fable-5-1`, `claude-fable-5-2`

2. **Record the platform for each workload.** The feature is offered on the Claude API, Claude Platform on AWS, Microsoft Foundry, Amazon Bedrock, Amazon Bedrock (bedrock-runtime), Claude Models on Google Cloud (Anthropic managed) and Claude Models on Google Cloud (Google managed). Mark all seven as beta.

3. **Flag the platforms without workspaces.** A refusal's credit token is what the retry redeems. On Amazon Bedrock, including bedrock-runtime, and on Claude Models on Google Cloud (Google managed), there are no workspaces, and the token is bound to your caller identity. Note which identity each of those workloads uses.

4. **Confirm that the header is sent up front.** A refusal includes a token only if its request had the beta, so adding the header after a refusal is too late for that request.